**Q: I assumed the Clarify plugin for Claude only lets you look things up in the CRM. Is it read-only?**

No, it goes beyond lookups. According to its listing in the Claude marketplace, the Clarify plugin lets users retrieve, create and update CRM records, so it writes as well as reads. The listing also says that users can analyze their pipeline and generate insights, all through conversation with Claude. On the lookup side, it names four things that can be queried without switching apps: deals, companies, people and meetings. The listed tools reflect both directions, with get-records and query-data appearing alongside create-records and update-records.